**Why would faster AI-driven attacks be a bigger deal for a company that runs AI agents than for one that doesn't?**

Because, in Anthropic's words, the acceleration "matters twice" for any organization deploying agents. Anthropic's May 27, 2026 article "Zero Trust for AI agents" lays out both reasons. First, the infrastructure that the agents run on is exposed to AI-accelerated offense just like the rest of the organization's estate. Second, the agents add something new of their own: autonomy to interpret goals, select tools, and execute multi-step operations. An organization with agents therefore faces the external speedup in attacks and also has software inside its systems making those choices.